**We store each Claude Tag channel's `slch_` ID in our own database. If a removed channel gets used again, does the old ID come back to life?**

It doesn't. Requests with the old ID return `404` after removal. What happens next depends on the on/off value that the channel inherits, such as from its Slack workspace, and removal never changes that value.

If the inherited value is on, Claude answers its next mention, and that mention sets the channel up again with a new ID. The channel then has no settings of its own and none of the deleted memory, so your stored ID is stale. If the inherited value is off, Claude stays off in the channel. The Claude Tag API is a beta for Claude Enterprise organizations only.